**I'd like to print a line like "Turn: N output tokens, M for thinking" after each question my tool agent handles. What goes in the loop?**

Start two counters at zero when the question begins, add to them after every Claude API request in the tool loop, and print once the loop exits. With the Claude Python SDK, where `response` is the result of `client.messages.create`:

```python
# before the loop
output = thinking = 0

# after each request
output += response.usage.output_tokens
if details := response.usage.output_tokens_details:
    thinking += details.thinking_tokens

# after the loop
print(f"Turn: {output} output tokens, {thinking} for thinking")
```

Keep the `if`. It confirms that `output_tokens_details` is present before the code reads `thinking_tokens` from it. Place the additions before the `stop_reason` check so that the final request is counted as well.